A student on a university capstone team has been told the project will use DevExtreme in Vue. She has an empty folder and no idea which packages to install, which release to choose, or how to get the components styled.

The devextreme-app-setup skill in DevExpress's Dx Devextreme plugin for Claude addresses that first step. It sets up DevExtreme in a new or existing app built with Angular, React, Vue, jQuery or ASP.NET Core (Razor). Its work has four parts: scaffolding a project, installing devextreme together with its UI wrapper, picking the version, and loading a theme. Because it handles existing apps as well as new ones, a teammate adding DevExtreme to code already written can use the same skill.